The current Claude tokenizer was introduced with Claude Opus 4.7. With it, 1M tokens corresponds to roughly 555k words, or about 2.5M Unicode characters. Models that came before this tokenizer fit about 750k words into 1M tokens. These approximations help in reading the 1M-token context window of models such as Claude Mythos 5.2, which holds roughly 555k words on the current tokenizer.